**Q: Our company is on Claude Enterprise. Is there a way to have our chats encrypted with our own key rather than one Anthropic holds?**

Yes, if your organization is eligible. The feature is called customer-managed encryption keys, or CMEK. It lets an eligible Claude Enterprise organization encrypt certain new Claude data at rest using a key that the organization keeps in its own cloud account, in place of a key managed by Anthropic. Chats, projects, and files are examples of the data it covers. Note the qualifiers: the encryption applies to data at rest, it covers certain data, and it covers new data.